Imagine an order-intake service that keeps the layout of its records in a `.json` file and wants Claude to answer in exactly that layout. No class or type in the codebase describes the record, so the service loads the file and sends its contents as plain JSON with the request. The same approach fits a schema lifted from an OpenAPI spec or assembled by code while the program runs. The Claude Platform feature that makes the response follow the schema is structured outputs, and this way of supplying it is a raw JSON schema.